Volunteers at a food bank use a Ruby app that drafts donor thank-you letters through the Claude API. Its developer wants a throttled request to show "try later" and a bad key to alert the admin, but her first attempt, `Anthropic::RateLimitError`, is not the right constant.

The Anthropic Ruby SDK keeps its exception classes in a dedicated namespace, `Anthropic::Errors`. The correct spelling is `Anthropic::Errors::RateLimitError`; the bare form without `Errors` should not be written.

Under that namespace, 400 is `BadRequestError`, 401 is `AuthenticationError`, 403 is `PermissionDeniedError`, 404 is `NotFoundError`, 422 is `UnprocessableEntityError` and 429 is `RateLimitError`. Statuses of 500 and above raise `InternalServerError`, and network failures raise `APIConnectionError`. The base classes are `APIStatusError` and `APIError`.

```ruby
rescue Anthropic::Errors::AuthenticationError  # 401: alert the admin
  # ...
rescue Anthropic::Errors::RateLimitError       # 429: try later
  # ...
```